Before building anything further, a QA tester wants to watch the frames that a meeting bot saved and confirm that a picture is really there. The bot was built on the Zoom Meeting SDK for Windows, and it left a raw video file named `output.yuv`.

A raw YUV file carries no header, so the player must be told what the data looks like. The zoom-meeting-sdk-windows skill in the partner-built Zoom plugin for Claude gives this ffplay command for playing one:

```cmd
ffplay -video_size 1280x720 -pixel_format yuv420p -f rawvideo output.yuv
```

Here 1280x720 is the skill's example frame size, and `-video_size` takes the frame dimensions in the form WxH. The `yuv420p` value names the I420/YUV420 planar format, and `-f rawvideo` marks the input as raw video with no container.